**Q: My quick finishers always end up with a word search, and I'd like better. What does Anthropic's lesson differentiation skill plan for them in ELA?**

The `k12-lesson-differentiation` skill requires an anchor activity, which its ELA rule R5 defines as a standard-aligned task for early finishers that is not busywork. It should connect to the lesson's ELA strand, and the examples given are independent reading and a writer's notebook extension.

Where it appears matters too. The activity is written in student-facing language in `shared.anchor_activity` and printed on all three student materials (below, at and above level), as well as appearing in the teacher plan. The rule states that "an anchor activity that exists only as a plan description is a failure."